You resume a Claude Code session, see a notice that its worktree is gone, and find the session running in whatever directory you started `claude` from. Along with that notice, the binding between the session and its worktree, the separate checkout it had been working in, has been cleared. Claude Code responds this way when the worktree directory has been deleted by the time you resume.